**Q: What controls do I have to reduce data exfiltration risk with web fetch in the Claude Messages API?**

There are four options to consider for the `web_fetch` tool:

* Disable the web fetch tool entirely.
* Use `max_uses` to limit the number of fetches in a turn.
* Use `allowed_domains` to restrict fetching to known safe domains.
* Use `url_sources` to stop client-side tool results from counting as a source of fetchable URLs.

The last option narrows one of the places from which Claude can otherwise take URLs. One caveat applies to the fetch limit: with Resumable Messages, which are in beta, a turn resumed with a resumption token can exceed `max_uses`.